**The MCP tools extension for the Linear bridge**

MCP tools is the extension in the Linear × Claude Managed Agents quickstart that lets the agent act rather than only reply, for example through Linear or GitHub MCP. It has three parts:

1. Add `mcp_servers` and `mcp_toolset` to `agents/linear-assistant.md`.
2. Put the credential in a `vaults/<name>.yaml` file, which `ant apply` manages from ant 1.34.
3. Pass `vault_ids` on the session.

The quickstart's CLAUDE.md offers this extension once the base bridge is working.